Listing spend limits from the Anthropic CLI (`ant`) dates to 2026-09-30, when release 1.38.0 introduced an endpoint for it. Two weeks later, on 2026-10-14, release 1.41.0 brought telemetry destinations into the Admin API along with an endpoint for testing a destination. For spend limit lists, that later release contributed a new error named `organization_type_not_supported`.